For work that lives in web apps and dashboards, Anthropic's Cowork team points users of Cowork, Claude's mode for delegating multi-step work, to one product in particular. The team's one-hour, on-demand webinar, "Cowork Workshop: Foundations", includes a part on using Cowork wherever work lives, and for web apps and dashboards the product it names is Claude in Chrome.